**Self-test: how tools are found and loaded in the Claude API**

These exercises cover the tool search tool, available on Claude 4.5 and later models, which lets Claude search a catalog of tool definitions and load matches on demand.

**1. A catalog grows from 20 tools to 400. Apart from token use, why does loading all of them cause trouble?**
Claude's ability to select the correct tool degrades past 30–50 available tools, and 400 is far beyond that range. Tool search presents only a focused group of relevant tools, which keeps accuracy high even for catalogs in the thousands.

**2. The word "celsius" appears only in the description of a tool's `unit` argument. Is that text searchable?**
Yes. Argument descriptions are covered by the search, along with argument names, tool names and tool descriptions.

**3. Twelve tools match a query, and the search input sets no `limit`. What is the largest number of results?**
Five. The API returns up to 5 matches by default. Claude can change that number by setting a `limit` in its search input.

**4. In what form do the matches arrive?**
They arrive as `tool_reference` blocks, which point to the matching tools.

**5. A teammate proposes code that looks up each `tool_reference` and supplies the full definition to Claude. Is it needed?**
No. The Claude API expands the references into complete tool definitions automatically.

**6. What happens after the expansion?**
Claude selects from the discovered tools and calls them.